Two colleagues at an energy consultancy disagree about how to talk to their research tool. Fatima thinks that she must memorize special syntax, and Ben just wants to type a question.

Both styles work in the Multi-Agent Research System, the Python `research-agent` demo in the `anthropics/claude-agent-sdk-demos` repository. After the agent is started with `uv run python research_agent/agent.py`, it accepts plain-language queries as well as slash commands, which begin with `/` and can be followed by an argument.

Ben can write a normal sentence:

```
What are current trends in renewable energy?
```

Fatima can name the kind of task and its subject:

```
/competitive-analysis Tesla
/market-trends artificial intelligence
```

The first command analyzes a company or product, here Tesla. The second researches trends in an industry, here artificial intelligence.